Late in a release cycle, a QA engineer sees an API call fail and doesn't know whether the fault lies in the server code or in her test. Postman's Agent Mode, an AI assistant powered by Claude models as the default selection, has a debugging sequence for this, as described in Anthropic's case study on Postman.

Agent Mode can identify the failed request, locate the error in backend code, modify and fix the test, and rerun the request to confirm a successful response. The rerun gives her a check on whether the fix worked. Agent Mode operates with full context of the developer's workspace, which includes tests, API history, and the underlying code.